# Plan Mode in the Claude Agent SDK

Plan mode is a permission setting in the Claude Agent SDK that separates thinking through a task from carrying it out. A Python program turns it on by passing `permission_mode="plan"` to `ClaudeAgentOptions`. An agent configured this way produces a detailed plan, performs none of the actions that the plan describes, and stops once the plan exists.

The Claude Cookbook's "chief of staff agent" notebook, published September 12, 2025, uses plan mode to ask for an engineering reorganization at a fictional startup. Its run loop has this shape, where `PLAN_PROMPT` is a string holding the request:

```python
from claude_agent_sdk import ClaudeAgentOptions, ClaudeSDKClient

MODEL = "claude-opus-5-5"
messages = []

async with ClaudeSDKClient(
    options=ClaudeAgentOptions(
        model=MODEL,
        permission_mode="plan",
        cwd="chief_of_staff_agent",
        setting_sources=["project"],
    )
) as agent:
    await agent.query(PLAN_PROMPT)
    async for msg in agent.receive_response():
        messages.append(msg)
```

`agent.query` sends the request, and `agent.receive_response()` yields the streamed messages, which the loop collects for later use.

The notebook picks Claude Opus 5.5 (`claude-opus-5-5`) on the grounds that Opus excels at complex planning. That choice shapes the prompt as well. Because the model prefers explicit information, the request states the team size, burn rate, runway and compensation outright, and it tells the agent to work from those figures without asking clarifying questions.

Nothing in the plan happens until a person acts on it. After someone reads the saved plan and approves it, the program sends another query with `continue_conversation=True` and with `permission_mode="plan"` taken out of the configuration. That second query is the one that executes the plan.